A biotech lab merged two research teams, and its tooling engineer wrote a job to rename the matching groups in Claude Enterprise and drop a few people from them. The job can alter some groups, while one that arrived from the company directory can't be changed.

The difference shows in the group's `source_type`. A group provisioned by the identity provider has `source_type: "scim"`, and the identity provider owns both its name and its membership. The Admin API cannot change either one, even with a key that holds the `write:rbac_groups` scope.

The job should check `source_type` before acting. For other groups, it can rename them and remove people with `DELETE /v1/organizations/rbac_groups/{rbac_group_id}/members/{user_id}`. For a `scim` group, the rename and any member removal are made in the identity provider instead.